# Reference: Tool Names in the Invezgo Connector for Claude

Invezgo connects Claude to Indonesia Stock Exchange (IDX) data. Its Claude marketplace listing shows tools by name only, in alphabetical order. The groups below sort those names by their wording and set them near the features that the listing describes.

**Chart tools**

```
chart
chart-indicator
index-chart
```

Invezgo offers price charts for both real-time and historical data. It also has technical indicator charts, which the listing places with the stock screener and price seasonality.

**Intraday and batch tools**

```
intraday
intraday-data
intraday-index
batch-intraday-data
batch-intraday-index
batch-order-book
```

Intraday data and the order book are among the connector's stated features, as are the order queue and running trade. Three of these names begin with `batch-`: two for intraday data and indices, and one for the order book.

**Names about ownership**

```
above-five-percent
above-one-percent
insider
free-float
```

**Names about brokers, inventory and flows**

```
broker-stalker
broker-stalker-list
candle-brokers
inventory-broker
intraday-inventory
flow-of-funds
footprint
```

**Names about company information**

```
financial
disclosure
calendar
information
```

The listing does not give parameters or output formats for any of these tools. It presents the connector through questions asked in plain English or Bahasa Indonesia, such as a request for a stock's foreign net buy over a week, and it describes the answers as backed by real market data.